A system prompt for a Claude Managed Agents agent on Amazon Bedrock can be as long as 100,000 characters, while the agent's description stops at 2,048 characters. To erase either text in an update, give it the value null; to keep it, leave it out of the request body. The prompt is set through `system` and the descriptive text through `description`, both optional parameters of the beta Update Agent endpoint, `POST /anthropic/v1/agents/{agent_id}`. For example, `{"system": null}` removes the prompt without touching the description.